**Q: My RAG app already embeds every chunk. Why would I pay for Claude to summarize each one first? What does that buy me?**

The goal is more informative embeddings. In the Claude Cookbook retrieval augmented generation guide (July 2, 2024), summary indexing has Claude write a short summary of each chunk, which is embedded along with the original text. The summary is meant to capture the essence of the chunk and to supply extra context during both the embedding and the retrieval phases.

The guide describes the benefit cautiously: the approach can *potentially* improve how well the system matches the most relevant documents to user queries. It is not presented as a guarantee. The same guide builds an evaluation suite covering precision, recall, F1, mean reciprocal rank and end-to-end accuracy, which lets you check whether summaries help on your data.